Tools such as `cerca_voci_di_prezzo`, `elenca_fonti_di_prezzo`, `leggi_documento`, `cerca_nei_documenti` and `elenca_documenti` are present once Plintify has been connected to Claude. Their Italian names refer to searching price items, listing price sources, and reading, searching and listing documents. Guidance on reading a firm's data with them is the job of one skill in the Plintify plugin, which its Claude marketplace listing calls dati-dello-studio.